Two budget analysts sit side by side, and their administrator has switched on the deeper handling of files in Chat for the whole office. It works for one analyst and stays off for the other, who files a help desk ticket. The technician finds that her Claude Desktop is version 1.13576.0.

The version explains the difference. In Claude for Government, release 2026.09.02.1 made a breaking change to the "Advanced file analysis in Chat" setting under Config > Product availability: the setting began to apply only on Claude Desktop 1.14271.0 or later. Version 1.13576.0 was the only earlier version with this feature, and on that version the feature is off until the app is updated.

Toggling the setting again will not help her. The technician should update her Claude Desktop to 1.14271.0 or later, where the administrator's setting applies.